Cowork in Claude Desktop is encrypted with a Claude Enterprise organization's customer-managed encryption key (CMEK), but one part of Cowork is excluded. Its **Global instructions** are encrypted with Anthropic's key. They are set at the account level and shared across all of a user's organizations. The **Instructions for Claude** section of Personal preferences works the same way and also stays under Anthropic's key.